A knitter's friend texts her a link to another seller's baby blanket on Etsy with the message "look at this one." She would like to understand what the listing does well, but she has no wish to copy it.

That is the job of `study-one-listing`, a skill in the Claude marketplace plugin Competitor Shop Tracker for Etsy. The skill looks closely at one public Etsy listing, going through its title, tags, price, details and options. It then says what the seller can learn without copying.

The skill is meant for when a seller sends a competitor's listing link, so the knitter would pass along the link her friend sent. Its scope is a single public listing; for comparing whole shops, the same plugin has a separate skill, `compare-etsy-shops`.